# How to update the AI Governance Currency Watch

The AI Governance Currency Watch (`references/currency-watch.md`) belongs to the `ai-governance-legal` plugin in Anthropic's GitHub repository anthropics/claude-for-legal. It was current as of May 2026 and says plainly that it goes stale. It also warns that an outdated list does more harm than having none, since it looks current while being wrong.

**Know the two triggers.** The file asks for an update when a date it lists has passed, or when a rule it lists has changed.

**Check an entry where the file says to check it.** Some examples follow, with the status recorded in May 2026.

- *New York City Local Law 144:* The law was in force and requires an annual bias audit for AEDT used in hiring or promotion. The place to verify is the NYC DCWP.
- *EU AI Act implementing acts:* EUR-Lex is where to look for the newest Commission implementing regulations on conformity assessment, standards and the AI Office.
- *National transposition in the EU:* The file named Germany, France, the Netherlands and Ireland as most active. National DPA sites are the place to check.
- *EEOC AI guidance (2023):* The guidance was still in effect. A notice-and-comment rule is the development to watch for.
- *US executive orders:* These change with administrations, so current policy needs verifying.

**Change the header along with the entry.** The top of the file carries this line:

```
**Last verified: 2026-05-10.**
```

Whenever any entry is updated, that date is to be updated too.